# How to Match an MCP App Widget to the Host's Theme

An MCP app widget is an interface rendered inline in chat, inside an iframe that the host mounts. The host describes its state in a host context object, available through the widget's `App` instance from `@modelcontextprotocol/ext-apps`. These steps follow the recommendations in the messaging reference of the `build-mcp-app` skill, part of Anthropic's `mcp-server-dev` plugin.

1. **Write a function that toggles a class.** The context field `theme` is either `"light"` or `"dark"`. Put a `.dark` class on the document root when it is `"dark"`.

2. **Subscribe to changes.** Assign `app.onhostcontextchanged = (ctx) => {...}` so that the widget follows live updates, for example when the user toggles dark mode or expands to fullscreen.

3. **Apply the starting theme once.** `app.getHostContext()` reads the current context, and it must be called after `connect()`.

```js
const applyTheme = (t) =>
  document.documentElement.classList.toggle("dark", t === "dark");

app.onhostcontextchanged = (ctx) => applyTheme(ctx.theme);
await app.connect();
applyTheme(app.getHostContext()?.theme);
```

4. **Organize the CSS.** Hold colors in CSS custom properties and override them in a `:root.dark {}` block. Set `color-scheme: light | dark` so that native form controls follow the theme too.

5. **Adopt the host's tokens.** The field `styles.variables` contains the host's CSS tokens. Passing them to `applyHostStyleVariables()` makes the widget's colors and fonts match the host chrome.

The same context object also carries `displayMode`, the mode the widget is in now, and `availableDisplayModes`, the valid targets for `requestDisplayMode`.